**We reach Claude through Microsoft Foundry. Can I trust the Claude API guidance on Agent Skills, or is it a different world?**

Mostly you can trust it. The Claude API details for Agent Skills carry over to cloud platforms that offer Skills, with exceptions in two areas: sharing scope (how custom Skills are shared) and each platform's availability.

Foundry has two such exceptions. Skills work on Hosted on Anthropic deployments only, and the skill version download endpoint, `GET /v1/skills/{skill_id}/versions/{version}/content`, is not supported there. Skills are also stable on Claude Platform on AWS and on Claude Models on Google Cloud (Anthropic managed).

Outside the API and cloud platforms, Skills are available in Claude Managed Agents, Claude Code and claude.ai as well.